**asset-comps: reaching the budget during research**

The asset-comps skill in Anthropic's anthropics/life-sciences repository sets a budget in its SKILL.md file. If that budget is reached during the Research phase, the skill tells Claude to stop, record under `gaps` each competitor still short of the coverage its threat level calls for, show the summary and move to Phase 3 without waiting, setting:

```
current_phase="synthesis"
```

The skill's reasoning is: "A map with stated gaps is worth more than research with no map".